**Q: We run production API traffic in the same Claude Console organization where our developers use Claude Code. I figured Claude Code had its own separate rate limits. Right?**

For most organizations, that's not the case. Claude Code traffic in the automatically created "Claude Code" workspace counts toward your organization's overall API rate limits, so it draws on the same allowance as your other API usage.

You can bound how much it takes. Open the Rate limits page in the Console and set a rate limit for the "Claude Code" workspace, which caps that workspace's share of the organization's limits.